Single quotes are required around a password in a `key=value` database connection string whenever another key comes after `password` or `sslpassword`, and a quote or backslash inside the password needs a backslash in front of it. An upgraded self-hosted Claude Managed Agents server starts only if its strings respect this, whichever release preceded it. Placement is checked too. Embedding `password=` within some other value isn't allowed, which leaves three valid locations: right after the username in a URL, the `password` key, or `PGPASSWORD`.